A plugin skill in Claude Cowork, such as the Commercial Legal plugin's `/review`, is a starting point that a team can customize with its own practices. The work done in a task can also be saved as a new skill. One prompt offers either route:

```
Make what we've done in this task so far into a skill, or edit the /review skill with my feedback.
```

A customized `/review` carries the team's playbook, red-flag list and fallback positions, and sharing it lets every reviewer score contracts the same way.